`cache_read_input_tokens` and its companion `cache_creation_input_tokens` are the two fields that verify prompt caching hits on a Claude Messages API call. Both arrive in the response, nested under the `usage` object. With a raw HTTP response captured in a shell variable, `jq` extracts them:

```bash
echo "$response" | jq -r '.usage.cache_creation_input_tokens'
echo "$response" | jq -r '.usage.cache_read_input_tokens'
```

Use `jq` here instead of `grep` or `sed`, since regex parsing of JSON breaks on quotes, escapes or multi-line content.